Months ago, a film festival gave Claude a named package of access to its scheduling tools, and staff have since attached it around Slack. A developer now wants a printout of every place it landed, without writing paging logic.

The package is a Claude Tag Bundle, and its attachments to channels and workspaces are called targets. The Claude Tag API, in beta and for Claude Enterprise organizations only, lists them when given the Bundle's `capp_` ID. In the Python SDK:

```python
import anthropic

client = anthropic.Anthropic()

targets = client.beta.organization.claude_tag.bundles.targets.list(
    "capp_011CZkZjLP1cWxj5EtMmdgbq"
)

# Automatically fetches more pages as needed.
for target in targets:
    print(f"{target.id}: {target.type}")
```

The `for` loop retrieves further pages by itself. The printout is not a full picture of Claude's access, though. Targets cover only channels and workspaces, so a Bundle attached to anything else has to be checked in claude.ai.